`IMeetingAudioController` is the audio controller of the Zoom Windows Meeting SDK. In the advanced bot example from the Zoom plugin's architecture guide (partner-built, in Anthropic's knowledge-work-plugins repository), it makes the bot auto-mute on join. The bot fetches the controller from `meetingService`, registers an event listener with `SetEvent()`, joins VoIP audio with `JoinVoip()`, and finally calls `MuteAudio(0, true)`, where user ID 0 refers to the bot itself.

```cpp
IMeetingAudioController* audioCtrl = meetingService->GetMeetingAudioController();
audioCtrl->SetEvent(new AudioEventListener());
audioCtrl->JoinVoip();
audioCtrl->MuteAudio(0, true);
```